**Keeping a refactor while dropping the tests added after it**

You asked a Claude Agent SDK agent to refactor a file, then sent a second prompt asking for tests, and now you want only the tests gone. With file checkpointing enabled, both prompts are checkpoints, each identified by its user message's UUID. The one to use belongs to the second prompt: the refactor survives and the tests are undone. Store every checkpoint UUID as it arrives, as the "multiple restore points" pattern does, and hand the second one to `rewind_files()` in Python or `rewindFiles()` in TypeScript.